**Q: Foundation Models framework plus Claude: when do I hand off, and where does the reply go?**

Hand off when the request outgrows a quick local task. Anthropic's Swift package for Apple's Foundation Models framework, announced June 8, 2026, lets a developer pass work to Claude when a request calls for multi-step reasoning, code generation and more. Fast jobs such as summarization or extraction are the ones suited to Apple's on-device models. As for the reply, Claude's response can be streamed back into the same view, so the answer appears where the user is already working in the app.